A failed piece of work should leave no partial changes in the sample shop from Anthropic's claude-cookbooks repository: every table returns to its earlier state, apart from the metrics counters, which are the single exception. That guarantee covers work done inside `Store.transaction()`. Alongside it, stock may not fall below zero, a cancelled order releases what it had reserved, and a saved and reloaded store is the same shop. The `RULES.md` of tinyshop lists these as rules 14 to 16.